**A refusal arrives even though a fallback was configured**

On a Claude API message thread (beta), the requested model's refusal can reach you although `fallbacks` was sent and no error appeared. One explanation is that the API couldn't rebuild the thread's conversation for the fallback model, leaving none to try. A Claude Sonnet 5.6 thread might lose Claude Sonnet 5.5 this way, and a Claude Opus 5.6 thread might lose Claude Opus 5.5. The API silently skips such a model. To make it reachable, drop the `thread` parameter and send the whole conversation.